Who operates the service determines which feature list applies to Claude on Google Cloud. If it is Google's Vertex AI, the platform is the one documented as Claude Models on Google Cloud (Google managed), and it has its own availability. If Anthropic operates it, look at what the first-party Claude API supports and then check the platform's listed exceptions, such as user profiles and computer use. That second offering is called Claude Models on Google Cloud (Anthropic managed).